Claude Enterprise is administered from three places. Organization settings hold most controls, such as groups and roles, connectors, governance, spend, and visibility. The company's identity provider (IdP), for example Okta or Microsoft Entra ID, holds group definitions and membership. Claude Console holds API keys and developer access as a separate organization. A fourth place, Claude Code's managed settings, belongs to the organization's platform lead. Knowing what each place holds saves an administrator from hunting for a setting in the wrong one.